**Reference Table: The 24 Tools of the EULER Plugin for Claude**

The EULER plugin in the Claude marketplace, which is used for managing a partner program with Claude, lists 24 tools by name. The table sorts them into five groups according to what their names refer to.

| Group | Count | Tools |
|---|---|---|
| Accounts and partner directory | 7 | `list_accounts`, `partner_directory_search`, `partner_directory_manage`, `partner_directory_profiles`, `partners`, `partner_access_diagnosis`, `partner_artifacts` |
| Referrals | 5 | `referrals`, `submit_referral`, `get_outbound_form`, `send_outbound_referral`, `resolve_referral` |
| Deals and finances | 5 | `get_search_deals`, `manage_deals`, `charges_lookup`, `company_invoices`, `commissions` |
| Partner contacts and portal | 3 | `list_partner_contacts`, `create_partner_contact`, `invite_partners_to_portal` |
| Flows and quizzes | 4 | `flows`, `flows_manage`, `quizzes`, `quizzes_manage` |

Sorted this way, accounts and the partner directory form the largest group, with seven tools. Referrals and the deal and financial tools have five each, flows and quizzes have four, and partner contacts and the portal have three.

Several naming patterns recur across EULER's tools. Four names contain the word `manage`: `partner_directory_manage`, `flows_manage` and `quizzes_manage` put it at the end, while `manage_deals` puts it first. Two names begin with `list_` (`list_accounts` and `list_partner_contacts`), and two begin with `get_` (`get_outbound_form` and `get_search_deals`). Five tools have single-word names: `partners`, `referrals`, `commissions`, `flows` and `quizzes`.